A single curl command is enough to fetch an organization's invites from the Claude API on the command line:

```bash
curl https://api.anthropic.com/v1/organizations/invites -H 'anthropic-version: 2026-10-21' -H "Authorization: Bearer $ANTHROPIC_API_KEY"
```

The API key travels as a bearer token in `Authorization`. The value `2026-10-21` is sent in the `anthropic-version` header, which this endpoint treats as optional. The endpoint being called is List Invites, a `GET` operation in the beta organization API.